`ShoppingSessionState.seen_products` is the provenance record for cart writes in the anthropics/commerce-agents reference shopping agent: it holds the ids filled in by the session's catalog and order reads. A cart write accepts only those ids (`check_provenance` and `remember_order_items` in `shopping_agent/gates.py`), although update and remove also accept a line already in the cart. The merchant agent has matching records, gated in `merchant_agent/gates.py`: staging takes only ids in `seen_listings` and `read_listings`, while apply and discard take only ids in `seen_changes`.